`components` and `created_by` are two nested fields in an example response from Get Plugin Version, the Claude Enterprise Plugins API endpoint that returns one version of a Plugin. `components` is an array, and its entries carry `name`, `description` and `type`. `created_by` is an object with `type`, `user_id` and `email_address`.

```json
{
  "components": [
    {
      "description": "description",
      "name": "review-pr",
      "type": "skill"
    }
  ],
  "created_by": {
    "email_address": "user@example.com",
    "type": "user_actor",
    "user_id": "user_01WxYzAbCdEfGhJkMnPqRsTu"
  }
}
```